An application that asks about events from the late summer of 2026 should consider how far each current Claude model's dependable knowledge extends. For Claude Sonnet 5.6 and Claude Opus 5.6, knowledge is most extensive and reliable through October 2026. For Claude Haiku 5.5 and Claude Fable 5.2, it is most extensive and reliable through June 2026. Each of these dates is the model's reliable knowledge cutoff.